The ORTEX plugin for Claude puts short-interest data first among the stock and financial data it provides. That lead group covers how heavily a stock is shorted, what the stock costs to borrow, days to cover, and the shares left to borrow. Alongside those four measures the plugin supplies the ORTEX short score. All of this is ORTEX's proprietary data, delivered inside Claude through a plugin in the Claude marketplace.